A QA engineer at a recipe website is writing test fixtures for a log parser. She needs a realistic sample of the header sent when Claude visits a page through a browser that Anthropic hosts, and she'd rather not guess at its shape.

That kind of visit is agentic browser use, in which some Claude products, including Claude Duet, complete tasks in a hosted browser at a user's direction. An example User-Agent header from such a browser is:

```
Mozilla/5.0 (X11; Linux x86_64) AppleWebKit/537.36 (KHTML, like Gecko; compatible; Claude-Agent/1.0) Chrome/154.0.0.0 Safari/537.36
```

It is the browser's own User-Agent with the `Claude-Agent` token added. The string is only an example, and the parts other than that token can change. Her parser should look for `Claude-Agent` rather than the whole line, so her fixtures can vary the surrounding text and still expect a match.